A Python bot that answers questions in a gardening forum crashes with a `TypeError` on the line that builds its first message. The crash began with the upgrade of the Anthropic Python SDK to v2.

In v1, `anthropic.types.MessageParam` was one `TypedDict`. In v2 it is a union of one type per role, as is `anthropic.types.beta.BetaMessageParam`. Calling either name raises a `TypeError`, and a type checker flags the call. The message should be written as a dict:

```python
# Before
message = MessageParam(role="user", content="Hello")

# After
message: MessageParam = {"role": "user", "content": "Hello"}
```

Subclassing either name raises the same error, so a subclass should extend a role's type, such as `UserMessageParam`. Annotations like `list[MessageParam]` remain valid, and messages that were already dict literals need no edit.